**Q: Checking my understanding of `anthropic_beta_workspaces` in Anthropic's Terraform provider: if I don't set `max_items`, there's no cap and it fetches everything, correct?**

Correct. `max_items` is the maximum number of items to fetch, and when it is unset or set to 0, all items are fetched.

Which Workspaces appear also depends on two Boolean arguments. `include_archived` controls whether Workspaces that have been archived show up in the response, and `include_default` controls whether the organization's default Workspace does. This block asks for both kinds and stops at 50 items:

```hcl
data "anthropic_beta_workspaces" "capped" {
  include_archived = true
  include_default  = true
  max_items        = 50
}
```